Choosing a model for a due-diligence research tool, a product manager has collected search-benchmark numbers from slide decks and forum posts. None of them say how the runs were set up, so she can't tell which ones are comparable.

The per-model Claude model cards are the place to look. They list the published agentic-search scores across models, and they document the configuration with which each published benchmark number was produced. That matters for DeepSearchQA and BrowseComp because a handful of Messages API parameters become load-bearing once an agent runs 30+ tool calls across hundreds of thousands of tokens.

If her engineers want to confirm a number, the Claude Cookbook notebook "Reproduce Claude's agentic search benchmark scores in the Messages API" supplies a Python harness. For a strict BrowseComp reproduction, they take the effort tier and compaction trigger from the model card.